The input-output flow of a standard Claude API conversation divides each turn into two phases. The input phase contains all previous conversation history plus the current user message. The output phase generates a response, which then becomes input for the following turn. Since previous turns are preserved completely, the total keeps growing until it approaches the context window limit, and that limit can cut off a turn's output.